A technology consultant who sets up software for advisory firms is asked by a client how an AI assistant can assemble one family's picture from email, the client database and the portfolio system together.

In Claude for Financial Advisors, a plugin for Claude Cowork, the piece that does the reading is `source-extract`. It pulls one system's data for one household and returns it as a filled field schema, a fixed set of fields with the values entered. The household must already be identified. A skill, meaning one of the plugin's workflows, that needs several systems read at once dispatches `source-extract` once per source. Reading email, the CRM (client relationship system) and the portfolio system therefore means three dispatches, each returning its own filled schema.